Elena, a platform engineer, runs Claude Code in auto mode, the permission mode in which a classifier reviews actions. She plans to write her wishes into the instructions her saved script hands each worker, assuming the reviewer will read them as coming from her.

That assumption is wrong for Claude Code dynamic workflows, the scripts that orchestrate many subagents. In such a script, `agent()` spawns one subagent and receives a prompt string:

```javascript
agent(`Audit ${file} for missing authentication checks.`, { label: file })
```

Claude Code marks that string as text the script computed. When the auto mode classifier examines what the subagent does, the prompt therefore isn't counted as a request from the user.

Workflow subagents do use Elena's permission rules. To avoid prompts during a long run, she can add the tools the agents need to her allow rules before she starts it.